**Q: How do I show that a Claude Code slash command stops for approval on purpose?**

Follow the decision point documentation pattern from the plugin-dev plugin's command-development skill. An HTML comment marks the pause, and further comments explain why the command cannot proceed automatically; in the skill's interactive deployment example, the stated reason is that deployment is risky. That example displays the target, the current version and the new version, offers "yes", "no" or "edit" as replies, and waits for input before the remaining steps, which are all automated:

```markdown
Target: $1
Current version: !`cat version.txt`
New version: $2

<!-- DECISION POINT: User confirms configuration -->
<!-- This pause allows user to verify everything is correct -->
<!-- We can't automatically proceed because deployment is risky -->

Review the above configuration.

**Continue with deployment?**
- Reply "yes" to proceed
- Reply "no" to cancel
- Reply "edit" to modify configuration

[Await user input before continuing...]
```